**Order of decisions: credentials first, then the Claude model**

A developer adopting Claude for Foundation Models, the beta Swift package that brings Claude to Apple's Foundation Models framework, may want to pick a model right away. Settling the shipping credential first is the better order, because one answer adds a check to model selection.

**Step 1: decide how the released app authenticates.** Shipping calls for either App Attest or a proxy on your own back end. A Developer API key, created in the Claude Console and scoped to one workspace, covers development without App Attest, which doesn't work in the Simulator.

**Step 2: if the answer is App Attest, look at data retention.** Retention is a consideration tied to the model for apps shipped this way, and it should be reviewed before a model is chosen.

**Step 3: shortlist from the supported models.** In three of the supported families, the IDs are:

| Family | Supported IDs |
|---|---|
| Haiku | `claude-haiku-5-5`, `claude-haiku-4-5-20251001` |
| Sonnet | `claude-sonnet-5-6`, `claude-sonnet-5-5`, `claude-sonnet-5`, `claude-sonnet-4-6` |
| Opus | `claude-opus-5-6`, `claude-opus-5-5`, `claude-opus-5`, `claude-opus-4-8`, `claude-opus-4-7`, `claude-opus-4-6`, `claude-opus-4-5-20251101` |

Fable and Mythos models are supported as well.

**Step 4: express the choice in Swift.** The `name:` argument of `ClaudeLanguageModel` takes a `ClaudeModel` value:

```swift
ClaudeLanguageModel(name: .opus5_5, auth: auth)
```

Compiled-in constants mirror the API model IDs, so `.opus5` stands for `claude-opus-5`. Each constant also carries its model's capabilities, which means you don't declare them yourself when you use one.